# How to Run and Record Fresh Inputs with modernize-verify

These steps follow the instructions that the Code Modernization plugin's `/code-modernization:modernize-verify` command gives Claude. Fresh inputs are ones that development did not use, and `$system` is the system name.

1. **Protect the development cases.** Their inputs, the legacy outputs and `cases.json` stay untouched. Read any development generator or runner first, because some delete their own inputs or outputs.
2. **Run both sides on every fresh input.** For an uplift (a move to a newer version of the same stack), run the old and the new runtime with the same driver and flags, never while the suite runs, and build the old side from a scratch copy of `legacy/$system`, not inside it.
3. **Stay inside the allowed folder.** Write only under `analysis/$system/equivalence/fresh/`, plus `fresh-cases.json` and `FRESH_EQUIVALENCE.json` beside it.
4. **Save real outputs.** Records, reports and responses, not just a status line, go in `fresh/legacy/<id>/` and `fresh/new/<id>/`.
5. **List them** in `fresh-cases.json`, with paths relative to that file's folder:

```json
{"cases": [{"id": "F01-out", "input": "F01", "title": "…", "legacy": "fresh/legacy/F01/out.txt", "new": "fresh/new/F01/out.txt", "mask": [...]}]}
```

6. **Mask sparingly.** Only what legitimately varies may be masked, with the reason stated, and one regex beats a list of byte ranges. An exception message is runtime-generated text rather than product output, so mask it or print only its class.
7. **Compare:**

```
python3 "${CLAUDE_PLUGIN_ROOT}/scripts/compare.py" analysis/$system/equivalence/fresh-cases.json --out analysis/$system/equivalence/FRESH_EQUIVALENCE.json
```

8. **Read the result.** An input counts only when it yields a non-empty output unlike every development output; a status line such as COMPLETED repeats by nature and adds nothing. Every difference that is not masked is a finding to report, never something to fix by editing an output by hand.